**Q: I thought Zoom's `user:master` scope was limited to core account details like email and password. Would assistants and profile pictures need something else?**

It's broader than that. Zoom's classic OAuth scope `user:master`, which is for viewing and managing a sub account's user information, lists those APIs too in the Zoom plugin's reference file in Anthropic's knowledge-work-plugins repository. It covers adding, listing and deleting a user's assistants, as well as listing and deleting user schedulers. Uploading and deleting a user's profile picture are included, and so are uploading and deleting Virtual Background files. The scope is also associated with "Get user permissions" and "Get user summary".